**More than 100k cells: fewer epochs, bigger batches**

Above 100k cells, a single-cell dataset calls for fewer training epochs, larger batches and a smaller validation share, with early stopping switched on. That is the suggestion in the scRNA-seq integration reference of the scvi-tools skill, which belongs to Anthropic's bio-research plugin. In numbers, it caps training at 100 epochs, uses batches of 256, and sets the training fraction to 0.9, all passed as arguments to the `train` method of an scVI model.

```python
model.train(max_epochs=100, batch_size=256, train_size=0.9, early_stopping=True)
```